**Getting a Windows Meeting SDK app onto VoIP audio**

Connecting to meeting audio counts as successful in the Zoom plugin's example when `audioCtrl->JoinVoip()` returns `SDKERR_SUCCESS`, a value of the `SDKError` type. Two things come before that call. The app fetches the controller from `meetingService->GetMeetingAudioController()`, stopping with "Failed to get audio controller" if it gets a null pointer, and it attaches a listener with `audioCtrl->SetEvent(new AudioEventListener())`. The architecture guide for the Zoom Windows Meeting SDK places these steps in `main.cpp`, inside `SetupAudioFeatures()`.

```cpp
audioCtrl->SetEvent(new AudioEventListener());
SDKError err = audioCtrl->JoinVoip();
if (err == SDKERR_SUCCESS) {
    std::cout << "[AUDIO] Joined VoIP successfully" << std::endl;
}
```